A rollback to a release with workload authorization grants (beta) follows a fixed sequence in self-hosted Claude Managed Agents:

1. Set `agent_identity.wag`.
2. Replace each missing or changed `wag` credential, the same way as when giving an agent access.
3. After a restore, repeat every deletion made after the backup, and stop again any agent access that had been stopped.
4. Only then put back the removed hosts of `wag` credentials and authorization servers.